**Q: I assumed Zoom's Server-to-Server tokens live longer than the user ones, since they're for unattended jobs. True?**

No. According to the authentication-flows guide in the partner-built Zoom plugin (Anthropic's knowledge-work-plugins repository), the access token lasts 1 hour in all four supported OAuth flows: Server-to-Server OAuth, Authorization Code, Authorization Code + PKCE and Device Code.

The long figure belongs to the three flows that involve a user. For Authorization Code, Authorization Code + PKCE and Device Code, the guide gives the lifetime as "1 hour (refresh: 15 years)". For Server-to-Server OAuth it says only "1 hour" and lists no refresh lifetime. Its Server-to-Server examples request a new access token when the cached one nears expiry.